A `server_tool_use` block stands for a command that Claude ran with the code execution tool in the Claude Messages API. In the response content, these blocks are interleaved with their tool result blocks, and Claude's text comes after them. With the Anthropic Python SDK, printing each block's `type` reveals that order:

```python
import anthropic

client = anthropic.Anthropic()
response = client.messages.create(
    model="claude-opus-5-6",
    max_tokens=4096,
    messages=[{"role": "user", "content": "Compute the sum of the squares of 1 to 5000"}],
    tools=[{"type": "code_execution_20250825", "name": "code_execution"}],
)
for item in response.content:
    print(item.type)
```